**lbo-model: explicit formulas instead of DATA TABLE**

The lbo-model skill in the model-builder agent plugin of Anthropic's anthropics/financial-services GitHub repository warns that Excel's DATA TABLE function may not work with openpyxl, the Python library it uses to generate standalone .xlsx files. Sensitivity tables should instead contain explicit formulas that reference the row and column headers through mixed references:

```
$A5   row input
B$4   column input
```

Each cell should show a different value. If all the values are the same, the formulas are not varying correctly.